`inferenceTokenWindowPeriod` is a setting for third-party (3P) deployments that Claude Desktop v20.24353.0 (2027-01-05) added. Its value `monthly` restarts every user's token count on the first of each calendar month, in UTC. The setting doesn't work alone: `inferenceMaxTokensPerWindow` and `inferenceTokenWindowHours` must be set too, and the hours should be 720 for older versions. At release, administrators had to update Linux devices before deploying any new setting, and they were told not to put this one into a Claude apps gateway's configuration yet, because the gateway then didn't start.